**Q: I assumed Claude only sees the parts of a tool's output that it needs. My third-party API returns huge payloads and I can't change it. Is my assumption wrong?**

Yes, for regular tool calling with the Claude API. Large tool results go back into the model's context and count as input tokens. Programmatic Tool Calling (PTC) is the feature meant for your situation. With PTC, Claude writes code that runs in the Code Execution environment, calls the tools from there, and strips irrelevant data before it reaches the context window, for example by grepping a large, noisy file for key information. This can dramatically reduce token consumption, and it is useful with third-party APIs and tools that you may not be able to modify directly. The Claude Cookbook PTC tutorial (November 24, 2025) demonstrates it in Python.